**Where do commands from Claude's bash tool physically run, and does adding the tool rule out zero data retention?**

They run in your own environment, because the bash tool is a client-side tool. Claude only names the command in a `tool_use` block, and your application executes it and returns the output.

Adding the tool doesn't rule out zero data retention (ZDR). The bash tool is eligible for ZDR, with one caveat: restrictions apply to Covered Models, so check whether the model you call is one of them. The tool is also eligible for HIPAA readiness. The endpoint to which these statuses apply is `/v1/messages` with the `bash` tool.